The `web_search` tool of Claude Managed Agents (beta) takes one of two recommended permission policies, depending on the data the agent works with. Use `always_ask`, which holds each search for approval, if the agent handles data you would not want sent in a search query. In other cases `always_allow` is recommended. Setting `allowed_domains` (`allowedDomains` in Java and PHP, `AllowedDomains` in C# and Go) does not settle the question: it decides which sites supply results and has no effect on the query's contents.